Marta, a consultant setting up single sign-on for a client, needs to pull group names from a nested list inside the login token. She knows query expressions from other tools and wonders which pieces she can rely on in the Claude apps gateway.

The gateway's `oidc.groups_jsonpath` field, set in `gateway.yaml` in place of `groups_claim`, accepts these parts of RFC 9535 JSONPath:

- `.name` or `['name']` selects a field.
- `[*]` selects each entry in a list.
- `[?@.field=='value']` selects the entries whose `field` is that string.

She combines them in one expression, then swaps in her identity provider's field names and ID:

```yaml
oidc:
  groups_jsonpath: $.user_authorization[?@.resource_id=='<id>'].permissions[*].name
```

The filter picks the entry, `[*]` walks its permissions, and `.name` takes each role name. The key requires v2.1.331 or later on each gateway replica; an older gateway fails to boot with it.